**Summarization versus an interval-prune rollover: cost**

Server-side summarization is, according to the README of Anthropic's computer-use-best-practices quickstart, a more expensive event than an interval-prune rollover, the moment when the kept-screenshot count drops back to its minimum. Summarization is a full extra API turn: the entire conversation goes in, a multi-paragraph summary comes out, and the next turn starts with a cold cache. A rollover only re-processes the changed suffix and produces no output tokens. Pruning is much faster and cheaper in the short run, but it may cost more across many future turns, because it never deletes user/assistant messages, which can accumulate.